Before starting a design document with Claude's help, a firmware engineer wants to know what the process will ask of him from start to finish. The doc-coauthoring skill in Anthropic's anthropics/skills repository, a set of instructions Claude loads for collaborative writing, tells Claude to act as an active guide through three stages.

In the first, Context Gathering, the engineer provides all relevant context while Claude asks clarifying questions. The second, Refinement & Structure, builds each section iteratively through brainstorming and editing. Reader Testing comes last: the document is tested with a fresh Claude that has no context. Since that instance knows nothing of the earlier conversation, the test is meant to catch blind spots before other people read the document. The engineer can expect to explain first, shape the sections second, and check the result last.